**I'm streaming a Managed Agents session, so why does text arrive in whole chunks?**

*I've built streaming UIs before and expected `agent.message` to trickle in while the model writes.*

In Claude Managed Agents (beta), `agent.message` events are buffered. Each one is emitted only after the model request that produced it completes, so you see that text all at once even though your stream is live. Your client isn't broken. To render text while the model is still generating it, use the separate capability for previewing responses with event deltas. Without those previews, the response text shows up in finished `agent.message` events.